Role names on a customer-held Enterprise Frontier Safeguards (EFS) S3 bucket depend on `organization_id` and `user_profile_id`, so the Terraform setup needs a record of the ids it first received. That record sits only in Terraform state, in a resource with no AWS counterpart whose `input` is `local.external_id` and whose lifecycle sets `ignore_changes = [input]`. Its name is `terraform_data.first_external_id`, and the bucket policy compares each later apply with it. You can force different ids by supplying them with `-var` and adding `"-replace=terraform_data.first_external_id"`, but after "Test setup" has passed, the renamed roles cut Anthropic off from the bucket.